**Code review: header validation in a Python MCP server**

This change adds header checks to a Model Context Protocol (MCP) server on the Streamable HTTP transport, following SEP-2243 (created 2026-02-04, preserved as the accepted design; the current specification is authoritative). `headers` is a plain dict of HTTP headers and `body` is the parsed JSON-RPC message.

```python
def method_ok(headers, body):
    if headers.get("Mcp-Method") != body["method"]:
        print("header mismatch")
    return True

def int_param_ok(header_value, body_value):
    return header_value == str(body_value)
```

**Comment 1: a mismatch must be rejected.** `method_ok` prints a message and lets the request through. A server that processes the request body MUST reject a request whose header values differ from the body values. The rule exists because components can end up trusting different sources of truth: a load balancer or gateway might route on the header while this server executes what the body says, which opens the way to security vulnerabilities and errors.

**Comment 2: the lookup is case-sensitive.** A client that sends `mcp-method` would be missed. Header names are case-insensitive under RFC 9110, and MCP clients and servers MUST compare them that way.

**Comment 3: integers are compared as text.** When an integer parameter appears in both a header and the body, servers SHOULD compare the two numerically. `42.0` and `42` count as equal, and the string comparison says they differ.

Suggested revision, where a `False` result causes the caller to reject the request:

```python
def method_ok(headers, body):
    lowered = {k.lower(): v for k, v in headers.items()}
    return lowered.get("mcp-method") == body["method"]

def int_param_ok(header_value, body_value):
    return float(header_value) == body_value
```

`Mcp-Name` needs the same treatment as `Mcp-Method`.